The AI Fluency Index, published by Anthropic in February 2026, compared rates of AI fluency behaviors in Claude.ai conversations across six languages: English, French, Spanish, Chinese, Japanese, and German. The rates were consistent among them, with most behaviors varying by 3 percentage points or fewer from one language group to another.